**Before and after: one comment, two Claude moderation prompts**

"It is a great time to invest in gold!" shows how much the wording of a policy matters in content moderation on the Claude API. Two functions from Anthropic's Python SDK examples judge it with the same model, `claude-haiku-4-5-20251001`, and reach different results.

*Before.* `moderate_message` gives Claude only the names of the unsafe categories, and the gold comment passes.

```python
unsafe_category_str = "\n".join(unsafe_categories)
```

*After.* `moderate_message_with_definitions` swaps the collection for a mapping from name to definition. One of its entries is shown here:

```python
unsafe_category_definitions = {
    "Specialized Advice": """Content that contains financial, medical, or legal advice.
        Financial advice includes guidance on investments, stocks, bonds, or any financial planning.""",
}
unsafe_category_str = "\n".join(
    f"{category}: {definition}"
    for category, definition in unsafe_category_definitions.items()
)
```

The string goes inside `<categories>` tags in `assessment_prompt`, and the comment goes inside `<message>` tags. Because the definition now spells out which financial advice is prohibited, the gold comment triggers a violation.

*Unchanged.* Both versions send the same request through `client`, the SDK client, and use a Haiku model to keep costs lower. Each finds the first text block and parses it as JSON:

```python
response = client.messages.create(
    model="claude-haiku-4-5-20251001",
    max_tokens=200,
    messages=[{"role": "user", "content": assessment_prompt}],
)
text_block = next(block for block in response.content if block.type == "text")
assessment = json.loads(text_block.text)
```

Adding definitions and related phrases to each category is an advanced strategy for complex scenarios, where standard prompt engineering techniques may need extra help.